**Closed the import wizard before choosing merge or keep?**

Leaving the Claude Desktop on third-party (3P) import wizard early, or never seeing its **Duplicates** step, doesn't lose the chance to decide what happens to a same-name imported project. The same two buttons, **Merge into existing** and **Keep separate**, are still available in the app. Open the duplicate project and look at the top of its page, or find the row beneath the duplicate's card. That card is on the **Projects** page.